iOS 26.4 or iPadOS 26.4 is the minimum system version, together with the latest Claude app, for using widgets that Claude builds in a chat. An extra large widget works only on an iPad or on an iPhone running iOS 27, and a widget made earlier gets that size when the user asks Claude to add the iPad size. For the best results, choose the newest Opus or Sonnet model. These are the requirements of custom widgets in Claude for iOS, a beta feature for Pro, Max, and Ultra plans.